**Worked example: automating the start and end of a workday with Claude Cowork**

Priya wants her briefing ready before she opens her inbox. She has the Productivity plugin in Claude Cowork and uses its `/start` skill, which reads her calendar, inbox and channels and writes a start-of-day briefing of one page.

First she makes a folder called `Daily` and points Claude at it. After a few days it holds these files:

```text
Daily
  2026-04-28.md
  2026-04-27.md
  priorities.md
```

The dated files follow the pattern `YYYY-MM-DD.md`, and each one receives that day's morning briefing and evening wrap. Because they sit together, the evening run reads what the morning run set out to do, and the briefing on Monday can review last week. Priya also creates a project from the folder, so that her priorities, mute list and tone stay attached.

Next she automates the routine. She could open Scheduled in the sidebar, but she asks Claude directly instead:

```text
Set up a scheduled task: run /start every weekday at 8:00am and /update every weekday at 6:00pm, both writing to Daily/<today>.md.
```

The result is an active scheduled task named "Daily bookends". Every weekday it runs `/start` at 8am and `/update`, the plugin's evening wrap skill, at 6pm. Both runs work against Calendar, Slack and Gmail, and both are appended to today's file in `Daily`, so the briefing is waiting when Priya sits down.